A few Platform engineers at Pluto, the Claude Academy example company, use Claude well above the level of their group. After the first usage review, Pluto gave those individuals per-member overrides in Claude Enterprise. Groups have caps sized to typical usage, and the organization as a whole has a ceiling. The default model is a mid-range one, and caps and requests are reviewed every month. Together these controls are Pluto's answer to the Spend decision.